Whenever a flaky integration test stumps Claude Code, Tomasz writes a summary of the session for a second model to review. His summaries keep dropping details, such as which command ran and what it printed.

The advisor tool in Claude Code removes the need for that summary. The advisor is a second, typically stronger model that Claude consults during a task. On each consultation it receives the full conversation, including every tool call and its result. It returns guidance, and Claude applies that guidance before continuing the work.

Tomasz can set one with `/advisor opus`, provided that his main model supports the advisor. Claude then decides when a consultation happens. The feature is deprecated and turns off in January 2027, and it isn't available on Amazon Bedrock, Google Cloud's Agent Platform, or Microsoft Foundry.